Do you need your own retry loop around Claude API calls in TypeScript? The Anthropic TypeScript SDK already repeats a request after a connection error, a timeout, 408 Request Timeout, 409 Conflict, 429 Too Many Requests or a 5xx server error. It does so up to twice, for three attempts overall, with no configuration. The count is controlled by `maxRetries`:

```typescript
// No retries for any request from this client
const client = new Anthropic({ maxRetries: 0 });

// Five retries for one request
await client.messages.create(
  {
    max_tokens: 1024,
    messages: [{ role: "user", content: "List two colors." }],
    model: "claude-opus-5-6"
  },
  { maxRetries: 5 }
);
```